**Auto mode in Claude Code project threads**

Auto mode is the mode that threads in a Claude Code project use when it's available. A thread is the session Claude starts for one task in a project, a feature in public beta. Under auto mode, most tool calls run without asking you. One limit applies to cloud threads: they don't read permission rules from a repository's `.claude/settings.json`. For those threads, you rely on auto mode and on the approvals you give when a thread asks.